**Q: Does claude-code-playground have conduct rules, and do they cover everyone?**

Yes on both counts. The GitHub repository anthropics/claude-code-playground, a playground of Claude Code setups, skills and demos maintained by the Anthropic DevRel team, has a Code of Conduct in the file `CODE_OF_CONDUCT.md`. Its CONTRIBUTING.md says that everyone taking part in the project is expected to follow it. The Code of Conduct is separate from the Contributor License Agreement in `CLA.md`, which the CLA Assistant workflow asks each contributor to sign when it checks a pull request.